After a sales call, four outputs can come from one step in Anthropic's sales plugin (anthropics/knowledge-work-plugins): a summary, a draft follow-up email, a summary for the team and proposed CRM updates. The README states, "Nothing is written to the CRM or sent until you say so." Input is pasted notes or a transcript, or just the name of the call when a call recorder is connected. The command is:

```
/sales:call-summary
```